**Q: No Beta badge and no Beta token on the page for our research preview MCP tunnel, yet tool calls still go through. What does that mean?**

Both observations fit together. An MCP tunnel created in claude.ai during the research preview keeps working, so the successful calls tell you nothing about your organization's access. Research preview access doesn't carry over to MCP tunnels in Claude Enterprise.

The signal is on the tunnel's page in **Organization settings > Tunnels**. When the organization has access, a research preview tunnel's page shows a **Beta** badge or a **Beta token**. Since yours shows neither, ask your Anthropic account team for access to MCP tunnels, and check the page again afterward.